**Pull request: stop sending running results to calls from Claude's code**

*Problem.* Our reporting agent on the Claude Messages API (`claude-opus-5-6`) has a custom tool, `export_ledger`, that takes about 12 minutes. The loop treats every call to it as an async tool call: it replies at once with a `tool_result` that has `status: "running"` and sends the real output later. We also use programmatic tool calling, where code that Claude runs calls our tools. Calls that come from that code can't be async, so the running result is wrong for them.

*Change 1: check who called.* The dispatcher now reads the `caller` field of each `tool_use` block. If the field names code execution, Claude's code made the call, and the dispatcher sends a final result.

*Change 2: respect the time limit.* Claude's code waits about 4 minutes for that final result, and an export needs three times as long. The dispatcher therefore starts the job and answers well inside the limit with a final result that says the work is still going:

```json
{ "type": "tool_result", "tool_use_id": "toolu_07", "content": "Export 31 started and continues. Call get_export for the output." }
```

The block has no `status: "running"`. Claude gets the file from a later call to our new `get_export` tool.

*Change 3: prefer direct calls.* The definition of `export_ledger` now has this field:

```json
"allowed_callers": ["direct"]
```

Claude then calls the tool itself, and a direct call can be async. Removing `allowed_callers` from the definition would have the same effect; we kept it explicit for readers.

*Reviewer note.* With change 3, exports no longer arrive from Claude's code. Changes 1 and 2 stay because other slow tools remain callable from code.